After load-testing a travel-booking agent, a developer is left with throwaway collections of agent notes filled with fake itineraries. He wants them gone entirely, change history included, and is unsure whether retiring them would accomplish that.

These collections are memory stores in Claude Managed Agents (beta), and the operation he needs is delete. `DELETE /v1/memory_stores/{memory_store_id}` permanently removes a store along with all of its memories and all of its versions, the immutable snapshots recorded at each change. The Python SDK method is `client.beta.memory_stores.delete()`, TypeScript uses `client.beta.memoryStores.delete()`, and the CLI command is `ant beta:memory-stores delete`.

Archiving does something narrower. It makes a store read-only and stops it from being attached to new sessions. That suits notes worth freezing, while test data with no further use calls for deletion. Neither step can be undone: deletion is permanent and archiving is one-way.